**Our app runs through Microsoft Foundry, and a second team uses Google Cloud. Is schema-constrained JSON from Claude still experimental on either one?**

No. The feature you mean is Claude's structured outputs, and its status is stable on both. Microsoft Foundry lists it as stable, and so do both variants of Claude Models on Google Cloud: the Anthropic managed one and the Google managed one.

The other platforms carry the same status. Structured outputs are stable on the Claude API itself, on Claude Platform on AWS, and on Amazon Bedrock, including bedrock-runtime. Platform support is only one condition, so also check that the model you call is one of the models that support structured outputs, such as `claude-opus-5-6` or `claude-sonnet-5-5`.